**How much extra `max_tokens` do I need on Claude Sonnet 5.6 if my code never used thinking before? We have a coding agent, a classifier, and a support bot.**

Thinking adds time and spends output tokens, so each of your Messages API workloads needs more room. These amounts apply to Claude Sonnet 5.6 at `low` effort, for code that previously ran without thinking:

| Workload | Add to `max_tokens` | Advice |
| --- | --- | --- |
| Coding, agents, documents | About 16,000 | Move to Claude Sonnet 5.6 |
| Classifiers | About 1,024 | Move to Claude Sonnet 5.6 |
| Chat and support | About 1,024 | Test first |

Your coding agent and classifier are recommended to move. The support bot deserves a trial beforehand, because its replies can start later than they do now. The figures are additions to your current limit, not new totals.